**Q: A user's connectors seem missing in Claude for PowerPoint. Can our OpenTelemetry data show whether the add-in fetched them?**

Check `mcp.fetch_status` on the turn's root span, `agent.query`. It reports how the Claude for M365 add-in's reading of the user's Claude account connector list ended:

- `success`: the list was read.
- `error`: a request for the list was refused or failed.
- `timeout`: a response took more than 5 seconds.
- `no_auth`: the add-in had no Claude sign-in token to send.
- `not_attempted`: the load had not finished by the end of the turn, or the add-in does not load Claude account connectors.

The second `not_attempted` case applies on a third-party platform connection, including one managed from the Enterprise Admin Console.